Drivers using a courier company's voice dispatch helper like its answers but hate the pause before each one. The helper is built on the Claude API and scores well on its eval, the fixed suite of scored test cases. Its developer assumes that eval-driven tuning only helps with wrong answers and plans to trim things by feel.

Hill-climbing on an eval, started with `/claude-api hillclimb`, covers this goal directly. The number being moved is usually the quality score, but just as often it is cost or latency going down. The condition is that quality holds. Each round runs the eval, reads the failures, changes something in the codebase and runs again, so the developer sees whether a faster version still scores as well. A change that shortens the pause while lowering quality does not meet the goal.